A developer adapting a research workflow for her firm needs to know how much price and earnings history to request for a company and its peers. Phase 3 of the `earnings-preview-single` skill, part of the S&P Global plugin in anthropics/financial-services, spells out the calls. Claude makes them for the subject company and for every selected competitor:

- Prices: `get_prices_from_identifiers` with `periodicity="day"`, covering the last 12 months.
- Earnings per share: `get_financial_line_item_from_identifiers` for `diluted_eps`, with `period_type="quarterly"` and `num_periods=8`.
- Company size: `get_capitalization_from_identifiers` with `capitalization="market_cap"`, taking the latest value.

The result is a year of daily prices, eight quarters of diluted EPS and one current market cap per ticker. Raw data from each call goes straight to a file in `/tmp/earnings-preview/`, and P/E ratios and returns are calculated from those files later, in Phase 6.